# Code review: rebuilding `messages` after compaction (Python)

The service under review calls the Claude API with claude-fable-5-2, a model with preserved thinking, and uses compaction (beta header `compact-2026-09-04`). Earlier in the conversation, a mid-conversation system message, which is a `role: "system"` entry in `messages`, gave a formatting instruction and changed the available tools. That entry was among the compacted messages. The variables below are the service's own: `compaction_entry` holds the returned block, and `kept_turns` holds the turns that follow it.

```python
messages = [compaction_entry, system_message, *kept_turns, user_message]
```

**Comment 1: restating the instruction is correct.** The original system message was summarized with everything else, so its text instruction stopped applying. A per-message effort level set there would have lapsed as well.

**Comment 2: the position is wrong.** A system message sitting before the kept turns invalidates all kept thinking blocks that come after it, and placing it between kept turns does the same to those that follow. Move it directly behind the new user message:

```python
messages = [compaction_entry, *kept_turns, user_message, system_message]
```

On subsequent requests, keep these entries as they are and append new turns after `system_message`.

**Comment 3: the tool change can ride in the block.** Add the `inline-tools-2026-09-15` beta header to the compaction request, and the returned block records the change in a `tool_changes` field. Return the block unmodified, with that header on every request containing it, and the API applies the recorded changes each time.

**Comment 4: handle a missing field.** A block without `tool_changes` is still accepted, but nothing gets applied. In that case `system_message` has to state the tool change again.